**`code_execution_result`**

`code_execution_result` is one of the shapes that the `content` of a `code_execution_tool_result` block can take in a Claude Messages API response. It holds `stdout` and `stderr` as strings and `return_code` as a number. Its own `content` field is an array of `code_execution_output` blocks, and every such block carries a `file_id` string.

```json
{
  "type": "code_execution_result",
  "stdout": "...",
  "stderr": "",
  "return_code": 0,
  "content": [{"type": "code_execution_output", "file_id": "..."}]
}
```